Costs are running over on a speed study for a wine-pairing assistant on the Claude API, and skipping the last confirmation looks like the easy saving. A measured latency search protects that step, since its numbers are the ones reported. The reserve for the final re-run covers one fresh full pass over the eval (the project's scored tasks) plus two rounds of removing each kept change once, the step that shows each change's share. The developer cuts the plan before cutting this reserve. Some budgets can't reach a final re-run at all. In that case the developer says so at the start and reports directions with rough sizes: which are solid, which are hints, and what it would cost to settle each.